**Decision Guide: Link or Email with the WeTransfer Plugin for Claude**

The WeTransfer plugin in the Claude marketplace sends files from a chat through the user's own WeTransfer account. A batch of files sent this way is called a transfer, and the plugin offers two ways to deliver one.

**Choose a link when you want to pass the files on yourself.** Ask for the files to be shared, and the plugin returns a download link that is ready to share. This works for a single file and also for many files at once, so a set of related files can be shared together.

**Choose email when you would rather send the files directly.** Add one or more recipients, and WeTransfer emails the transfer to them. The email is sent from your own account. A title and a message can be included, and both are optional.

**What stays the same on either route.** Every transfer is created in your own WeTransfer account. That has two consequences:

- The transfer shows up in your WeTransfer transfer history.
- The limits and the expiry of your WeTransfer plan apply to it.

Because your plan governs both routes, picking email over a link, or a link over email, does not take a transfer outside those limits or that expiry. The choice comes down to who delivers the files: you, by sharing the link, or WeTransfer, by emailing the recipients you named.